The payroll-prep skill in Anthropic's Small Business plugin specifies what the run sheet's employer taxes line says when no payroll provider is connected. The line reads "not available — no payroll provider connected", and the total is labeled gross wages only. With a provider connected, the figure can be shown: the skill states that Gusto and QuickBooks Payroll both supply it. In that case the sheet should name whichever of the two the number came from.